# A pairing session on a long-running TypeScript agent

Mira and Tomas are moving an agent built on the Claude TypeScript tool runner to API version `2026-10-21`.

**Tomas:** Our runner had `compactionControl: { enabled: true, contextTokenThreshold: 100_000 }`. What summarizes the conversation now?

**Mira:** The API does. Client-side compaction is removed from the tool runner in the TypeScript SDK, and in the Ruby SDK too. The old design sent one more request from our process to get the summary. Server-side compaction builds it inside the API.

**Tomas:** So how do we keep the 100,000-token behavior?

**Mira:** It's a beta, so we list `compact-2026-01-12` in `betas`. Then we add an edit to `context_management`, with a trigger counted in input tokens:

```typescript
const runner = client.beta.messages.toolRunner({
  // ...
  betas: ["compact-2026-01-12"],
  context_management: {
    edits: [{ type: "compact_20260112", trigger: { type: "input_tokens", value: 100_000 } }]
  }
});
```

**Tomas:** I wanted to try 40,000 on staging so it fires sooner.

**Mira:** That is under the minimum. The trigger can't be lower than 50,000 tokens.

**Tomas:** And if I'd rather pick the moment myself, say after the research step ends?

**Mira:** The runner has a method for choosing when the conversation is compacted:

```typescript
runner.compactBeforeNextTurn();
```

**Tomas:** The Ruby team will ask about their version.

**Mira:** Theirs is `compact_before_next_turn`, called on the runner.